**Q: A colleague wants to memoize our Okta token provider permanently so the Claude client "only authenticates once." Good optimization?**

No, because the SDK doesn't authenticate only once. With Workload Identity Federation (WIF), the Anthropic access token you get in exchange for an Okta JWT is short-lived. In SDKs where the identity token option takes a token provider, such as `identity_token_provider` in the Anthropic Python SDK, the SDK calls that provider every time the Anthropic access token approaches expiry. The provider should return a fresh token on each of those calls rather than one cached indefinitely. Drop the permanent cache and let the function request a new token from Okta's `/v1/token` endpoint whenever it runs.